**Create Tunnel Certificate**

Create Tunnel Certificate is the operation in Anthropic's Tunnels API that makes a certificate for a tunnel. It is a POST request to `/v1/tunnels/{tunnel_id}/certificates`, where `{tunnel_id}` stands for the tunnel's ID. Because the Tunnels API is in research preview, the call requires a beta header, and the API may change without a deprecation period.

```http
POST /v1/tunnels/{tunnel_id}/certificates
anthropic-beta: mcp-tunnels-2026-06-22
```